**The most valuable input to a new proposal**

No material does more for a future draft than the applications and proposals an organization has already submitted, whether they won or lost. Claude is directed to collect them from uploads, M365 or Drive, drawing only on a store confirmed to belong to the organization and searching it by the organization's name. The rule on stores follows `shared/tenant-scope.md` in Anthropic's Small Business plugin, and the instruction as a whole belongs to that plugin's grant-rfp-writer skill.